**What's the difference between `All()` and `AllStreaming()` in the Go SDK?**

*Autocomplete has shown me both names while working on a Claude chat feature with tools, and I can't tell which goes where.*

They belong to two variants of the tool runner, the beta helper in Anthropic's Go SDK that automates the tool use loop. `All()` is the iterator for processing each message in the conversation on the regular runner, which you create with `client.Beta.Messages.NewToolRunner`.

`AllStreaming()` goes with the streaming variant. To stream, construct the runner with `NewToolRunnerStreaming()` and then iterate over it with `AllStreaming()`. Treat those two names as a pair: the streaming constructor first, the streaming iterator second. A chat feature can therefore stream without giving up the runner for a manual loop.